A QA tester has a fresh build of a Linux app with Zoom meetings embedded and only a few minutes before a demo. He needs a handful of fast tests to tell whether the basics work.

The Zoom plugin's "Meeting SDK Linux 5-Minute Preflight Runbook", in Anthropic's `knowledge-work-plugins` GitHub repository, includes three quick probes for this:

- Initialization and authentication of the Meeting SDK succeed before any attempt to join or start a meeting.
- The join or start flow completes once on the target platform without stale state.
- The core media controls, which are audio, video and share, respond to expected events.

He should run the second probe on the target platform itself, as the runbook specifies. If a probe fails, the runbook's fast decision tree, which follows the probes, maps symptoms such as signature errors or failed joins to likely causes.